To bring a CI result or a monitoring event into a Claude Code session, the sending system makes an HTTP POST to a port on the machine where Claude Code runs. A local MCP server listening on that port takes the payload and pushes it to Claude. That server is a Claude Code channel in its webhook form. Team and Enterprise organizations have to enable channels explicitly, and the feature is at the research preview stage.